**Troubleshooting: a read-only Claude Agent SDK agent never asks clarifying questions**

*Symptom.* An agent built on the Claude Agent SDK was limited to reading files. Since that change, the application has not received a single clarifying question from Claude.

*First check: the `tools` array.* Claude asks clarifying questions by calling the `AskUserQuestion` tool, which is available by default. The default stops helping once you specify a `tools` array to restrict Claude's capabilities. A read-only list with only `Read`, `Glob` and `Grep` leaves Claude unable to ask, so `AskUserQuestion` has to be named in the array.

*Second check: the callback.* A call to `AskUserQuestion` reaches your code through the `canUseTool` callback (`can_use_tool` in Python), with `AskUserQuestion` as the tool name. Confirm that the query options pass this callback, because it is how your application receives the questions.

*Fix in Python.* Here `can_use_tool` is your own async callback function:

```python
async for message in query(
    prompt="Analyze this codebase",
    options=ClaudeAgentOptions(
        tools=["Read", "Glob", "Grep", "AskUserQuestion"],
        can_use_tool=can_use_tool,
    ),
):
    print(message)
```

*Fix in TypeScript.* The same two options are spelled `tools` and `canUseTool`:

```typescript
for await (const message of query({
  prompt: "Analyze this codebase",
  options: {
    tools: ["Read", "Glob", "Grep", "AskUserQuestion"],
    canUseTool: async (toolName, input) => {
      // Placeholder that approves every call
      return { behavior: "allow", updatedInput: input };
    }
  }
})) {
  console.log(message);
}
```

The TypeScript callback above is only a placeholder. It approves every call and collects nothing from the user, so replace it with code that displays the questions and returns the answers.